Claude's diagnostic of a misconception, the questioning that finds where a person's reasoning about a concept breaks, works from conversation alone and requires no files. Files come in only when you want a personalized workbook built from your own numbers. In that case, attach a CSV or XLSX export of your data. Claude Opus 5.5 scans across the full dataset and builds the analysis around your actual figures.